When a workshop host announces a different event server URL mid-session, running `git pull` picks up the change, and `export EVENT_URL=...` is the alternative that overrides it. Participants otherwise don't need to type the URL or the world seed, because `setup.sh` loads both on its own. The place they come from is `.env.event`, a file in the directory of Agent Battle, Anthropic's Minecraft workshop on Claude Managed Agents.